Only three cents separated changing settings mid-session ($0.95 USD) from changing them on the request that triggered compaction ($0.92 USD) in Anthropic's long issue-triage sessions. That triggering request still held the whole conversation, so the prompt cache was written again. The changes were a move from low to default effort plus one added tool, on an earlier Claude model without the prefix check, and accuracy held within run-to-run noise. The lowest cost, $0.75 USD, came from waiting for the first request after the compaction.